A job of 250,000 Claude API requests can't go into one asynchronous submission, because the ceiling for a single batch is 100,000 requests. Size matters as well: a batch tops out at 256 MB, so a smaller number of very large requests can hit that cap first. These are the per-batch limits of the Message Batches API, which processes Messages API requests asynchronously.